**Three requests for a four-minute test run**

A coding assistant for a web team has a custom `run_tests` tool that needs 4 minutes. Users see nothing during that time, so the developer wants Claude to say something first.

With async tools on the Claude API, an example conversation on `claude-opus-5-6` takes three requests. The wait tool, which lets Claude pause for results, is declared in `tools`.

1. The application sends the user's task, and Claude calls `run_tests`.
2. Right away, the application adds a `tool_result` with `status: "running"`. Claude says that the tests are running and calls `wait`.
3. When the tests finish, the application adds a result for `wait` and a second result for `run_tests` holding the outcome. Claude reports which test failed.

The waiting happens between requests 2 and 3: the application holds the `wait` call unanswered until the test run is done.